Staff at a theatre-ticketing company request access through a small web form with a dropdown of permission levels. One morning the dropdown still has the right number of rows, but every row is blank. The only recent change was a newer version date in the form's backend requests.

The backend fills the dropdown from RBAC (role-based access control) roles in the Claude Admin API, and it labels each row with the role's `name` field. In Claude API version `2026-10-21`, RBAC roles stopped returning `name`. The field to read instead is `display_name`.

For requests sent with `anthropic-version: 2026-10-21`, the Python line that builds the labels becomes:

```python
labels = [role["display_name"] for role in roles]  # previously role["name"]
```

The developer also searches the backend for other places that sort or match roles by `name`, since those read the same missing field.